Consider a support agent running on Claude Opus 5.6 that intends to look up an order and then check its shipping status. The lookup reveals that the order was cancelled, so the second step no longer makes sense. An agent that can reason about the lookup result before its next call is able to change course at that moment. Claude Platform calls this capability interleaved thinking: thinking that takes place between tool calls, so that an agent adjusts its plan to what it finds.